The Verify connection checks for a Claude Enterprise MCP tunnel search the tunnel client's log for `relay authenticated`, the sign that Anthropic accepted the connect token. They don't show which route the traffic took. A tunnel client that was never given the HTTP forward proxy's address connects directly to Anthropic and passes anyway, then gets disconnected once the egress policy or your network team closes that direct route. Forward proxy use is confirmed separately, with the tunnel client's `doctor` command, and the direct route should stay open until that check passes.